Dolores runs production at a plant that has kept its morning numbers on a SharePoint page for years, and she hoped her new assistant would fill that page in for her. The Claude for Manufacturing plugin does not do this. Its command-center guidance, `shared/command-center.md` in anthropics/claude-plugins-official, covers plants that keep a genuine command-center page in SharePoint or a BI tool, and says the plugin still does not write to it. The plugin produces the page content, and the person pastes it.

Behind this is the plugin's binding rule that Microsoft 365 is read-only by default, and that no skill may assume it can write a file back into M365. So Dolores takes the content the plugin produces and pastes it into SharePoint herself. The plugin is a reference implementation and is not actively maintained.